# Troubleshooting advisors in Claude Managed Agents

An advisor is a roster entry, `{"type": "advisor", "model": ...}` in `multiagent.agents`, that lets an agent's working model consult a more capable model mid-turn.

**First check: SDK version and beta header.** In Python, the typed roster shape requires `anthropic>=0.121.0`. Calls also need `betas=["managed-agents-2026-04-01"]`, the standard Managed Agents beta header under which the advisor entry works.

**`agents.create` returns a 400 after you change models.** The server validates the advisor model when the agent is saved. The model has to be permitted as an advisor, and the combination of that model with the agent's own model has to be one the platform allows. An ineligible pairing fails here and not at runtime. Pick a different advisor model or working model and create the agent again.

**A roster with two advisors will not save.** The limit is one advisor entry per roster, enforced by the server at save time. Remove the extra entry.

**A specialist named `anthropic.advisor` will not save alongside the advisor.** The advisor entry occupies that name in the roster, so no specialist agent can take it. Give the specialist another name.

**The advisor ran, but your log shows no advice text.** The delivery may have come back redacted, meaning that the advisor model's policy withheld the content. Inspect the `content` of the `agent.thread_message_received` event for a `"redacted"` block before you join the `"text"` blocks:

```python
def advice_text(content):
    if any(block.type == "redacted" for block in content):
        return "[redacted advice: content withheld by the advisor model's policy]"
    return "".join(block.text for block in content if block.type == "text")
```